**GitHub refuses a new cloud session**

Starting a new cloud session in Claude Code on the web can fail to get repository access because GitHub refuses it. The next step in that situation is a check of your GitHub access, which lives in settings. Release 2.1.359 of Claude Code (January 5, 2027) added a shortcut to that check in the form of a button labelled "See how to fix".